# Worked example: a federation issuer from creation to archive in the Claude API

An administrator wants to create a federation issuer through the Claude API's beta Federation endpoints, review it, change it and later archive it. The five issuer operations cover that whole sequence.

**The credential.** The administrator has an Admin API key, but it is of no use here, because no Federation endpoint accepts Admin API keys. That holds for everything under `/v1/organizations/federation_issuers` and `/v1/organizations/federation_rules`. Each request below is made with an OAuth access token that has the `org:admin` scope.

**Creating the issuer.** The first request is a POST to the collection path:

```
POST /v1/organizations/federation_issuers
```

**Seeing all issuers.** Changing the method to GET on that path lists federation issuers:

```
GET /v1/organizations/federation_issuers
```

**Reading the one issuer.** To retrieve a single issuer, the administrator adds its ID to the path:

```
GET /v1/organizations/federation_issuers/{federation_issuer_id}
```

**Changing it.** The update goes to the path that was just read, this time with POST:

```
POST /v1/organizations/federation_issuers/{federation_issuer_id}
```

**Archiving it.** The final request is another POST, with `/archive` after the ID:

```
POST /v1/organizations/federation_issuers/{federation_issuer_id}/archive
```

The sequence used three POST requests (create, update and archive) and two GET requests (list and get) across three distinct paths. The `org:admin` token was needed for all five, the two reads included.